**Q: I searched for a "service key deleted" event in the compliance feed and found nothing. How do I see when an org service key stopped being valid because someone pulled it?**

Search for revocation. The Compliance API logs `service_key_revoked` when an org service key is revoked, and `GET /v1/compliance/activities` returns it:

```
GET /v1/compliance/activities?activity_types[]=service_key_revoked
```

The activity includes `service_key_id`, the tagged ID of the revoked key, and `service_name`, the org service name. Both are required strings on this type. Don't confuse it with `service_deleted`, which is logged when the org service itself is deleted, or with `scoped_api_key_deleted`, which concerns scoped API keys.